Including `caching` in the Claude API advisor tool definition (beta) turns on caching for the advisor model's own prompt. From then on each advisor call writes a cache entry at the chosen TTL (time to live), so later calls in the conversation read the stable prefix. With the field omitted, the advisor's prompt is not cached.

```json
{
  "type": "advisor_20260301",
  "name": "advisor",
  "model": "claude-opus-5-5",
  "caching": {"type": "ephemeral", "ttl": "1h"}
}
```